When an Agent Skill has Claude open a PDF with Python, its `SKILL.md` instructions should spell out which package is needed and how it is called:

````markdown
Install required package: `pip install pypdf`

Then use it:
```python
from pypdf import PdfReader
reader = PdfReader("file.pdf")
```
````

One caution applies: Skills running through the Claude API cannot install packages at runtime, unlike those on claude.ai, so authors need to check that a listed package is available. Putting the install command ahead of the usage code is known as being explicit about dependencies.